The 200K-token context window is the cap on earlier Claude models, according to the Claude Cookbook's context engineering notebook (March 20, 2026), in contrast to the 1M-token window of Claude Sonnet 4.6 and Claude Opus 4.6. On a model with the 200K cap, the API rejects the next request once context exceeds the limit. An agent that has no context management cannot continue past that point, and its task stops mid-run.